**Email campaigns, pipeline and contacts through Claude**

Creating an email campaign, editing it and sending it are tasks that one Claude marketplace listing says users can do through its connector. That same listing adds building automations, managing a sales pipeline, organizing contacts and adding tags. All of these capabilities are claimed for the ActiveCampaign connector, which links Claude to a user's ActiveCampaign account.